**`CLAUDE_CODE_FORCE_SYNC_OUTPUT=1`**

`CLAUDE_CODE_FORCE_SYNC_OUTPUT=1` stops display flicker in Claude Code while leaving the current renderer in place, so no switch to fullscreen rendering is needed. It fits a narrow case: flicker is the only display problem, the terminal supports synchronized output, and Claude Code doesn't auto-detect that support. Emacs `eat` is an example of such a terminal. If the scroll position also jumps while Claude is working, flicker isn't the only problem, and fullscreen rendering is the fix to use.